Before sending a stored transcript to Claude, a developer may wonder what needs rearranging. Two assistant entries in a row, or two user entries in a row, can stay as they are, because the API accepts them and merges them into one turn. A transcript that opens with the assistant does need a change, since the opening entry must come from `user`. These are the Claude API's ordering rules for the `messages` array, illustrated here in TypeScript:

```typescript
const messages: Anthropic.MessageParam[] = [
  { role: "user", content: "Define latency." }, // must be first
  { role: "assistant", content: "It is delay." },
  { role: "user", content: "Thanks." },
  { role: "user", content: "And throughput?" }, // merged with the line above
];
```